Turning off every form of compaction in Claude Code, so that neither `/compact` nor the rewind menu's summarize options can be used, takes the environment variable `DISABLE_COMPACT` with the value `1`. If manual `/compact` should remain usable, choose `DISABLE_AUTO_COMPACT` instead, since it stops automatic and idle compaction while leaving that command in place. In Windows CMD, the full shutdown looks like this:

```batch
set DISABLE_COMPACT=1
claude
```